Sosa Governor is a plugin listed in the Claude marketplace on claude.com. Its listing describes it as SOSA governance for Claude Code, and it spells the acronym out as Supervised, Orchestrated, Secured, Agents. The plugin takes the first half of its name from that acronym. It bundles one skill, named sosa-governor, with three hooks that run before a tool call, after a tool call and at the start of a session.